Preparing a slide for her manager, a developer of a logistics-planning agent on the Claude API has several cost figures for the new configuration. The best-looking one came from the run that made her pick it.

Savings from an eval-driven cost search should be reported as fresh-run means, the averages over new runs of the chosen configuration, and never as the favorable end of a spread. One measured program shows the gap:

| Comparison | Fresh-run means | Cheapest selection pass |
|---|---|---|
| Versus the same model's high effort setting | -46% | -50% |
| Versus the old-model baseline | -43% | -48% |

The single cheapest pass overstated the saving by four to five points. Those figures belong to that program and were costed from its eval harness's token ledger. Her slide should carry the means from her own fresh runs.